**Clerq MCP: Semantic Patent Retrieval for LLM Workflows**

Clerq MCP is a plugin that appears in the Claude marketplace on claude.com. Its listing summarizes it in one line, "AI-powered patent retrieval and analysis capabilities," and goes on to describe semantic patent retrieval and analysis meant for workflows driven by large language models (LLMs). Two activities are named in that description: retrieval, which means finding and fetching patents, and analysis of patents.

The search technology belongs to Clerq. When an LLM is connected to the Clerq MCP, it gains access to Clerq's proprietary semantic patent search engine together with Clerq's retrieval capabilities. The listing says that this connection "will dramatically improve patent research workflows." That statement is the listing's own claim about the product and should be read as such.

The collection of documents behind the engine is called the patent corpus. By the listing's account, the corpus holds over 169M patents, drawn from over 60 patent jurisdictions. Both figures are given as lower bounds, since each is preceded by the word "over."

A search of these patents can begin in either of two ways. The user may phrase a query in natural language, meaning ordinary words and sentences, or may supply patent numbers as the query. The Clerq MCP accepts both kinds of input.